Pulling structured fields out of a form, invoice or contract as JSON is done against a schema. A user may supply that schema or have it drafted for them. Both routes are supported by Unstructured Transform, the Claude marketplace plugin for turning documents into AI-ready data, which extracts structured JSON from a document against a schema.